**`inferenceCredentialHelper` in Claude Desktop on 3P**

`inferenceCredentialHelper` is the setting for a credential helper in Claude Desktop on third-party (3P). The helper is an executable that prints the credential for the self-hosted LLM gateway to stdout at runtime, and that credential is what the app sends to the gateway. It fits organizations that already have tooling that obtains a gateway credential. The other authentication choices are a static API key and single sign-on.